**Two keys named `type` in one Claude image block? Which is which?** *I'm new to the Messages API and assumed one was a typo.*

Both belong there, at different levels. The outer one labels the content block, and for a picture it is `"type": "image"`. Nested in that block is an object called `source`, and its own `type` states how the image is delivered. It takes one of three values: `base64` for encoded bytes in the request, `url` for a web address, or `file` for an image uploaded through the Files API.

```python
{
    "type": "image",       # the kind of block
    "source": {
        "type": "url",     # the delivery method
        "url": "https://platform.claude.com/docs/images/vision-example.jpg",
    },
}
```

When you change delivery methods, the outer `type` stays `image` and only the contents of `source` change.